`~/.claude/` is the one folder where transcripts are kept by **Code** in Claude Desktop on third-party (3P), by **Code** in standard Claude Desktop (the claude.ai sign-in mode), and by Claude Code in the terminal. On a device without the migration to Claude Enterprise turned on, each desktop mode lists only its own Code sessions, yet each reads the transcripts in this folder to count usage. As a result, the figures that standard Claude Desktop shows for `/stats` in **Code** include sessions from both modes and from the terminal.